**Q: Claude isn't working for me or anyone else in my office. Is there an official place to confirm an outage and see how the fix is going?**

Go to status.claude.com. That is where confirmed Claude service incidents are posted, meaning disruptions where Claude is unavailable or significantly degraded for all or most users. For any active incident, the page gives real-time updates on its scope, its impact, and progress toward resolution. One exception to keep in mind: if you're seeing a message about "unexpected capacity constraints," that won't be listed on the status page, since it reflects normal load management under high demand. In that case, try again in a few minutes.